**What a person should learn from a reply to their data request**

Someone who has asked about their personal data should find their rights in the reply, including the right to complain to a supervisory authority. They should also see which regulation applies (GDPR, CCPA, etc.), a specific timeline for the response, what identity verification is required, and whom to contact for follow-up. These five points are the key template elements for data subject requests according to `/legal-response`, a skill in Anthropic's Legal Productivity Plugin that assists with legal workflows without providing legal advice.